How long a Claude Managed Agents (beta) webhook endpoint has been failing without a break matters for auto-disable, while the number of failed deliveries doesn't. One `2xx` response restarts the window, which protects the endpoint from a lone event that fails on and off. Unbroken failure over a sustained period ends with the `disabled_reason` `auto-disabled after sustained delivery failures`. No such period applies when the URL resolves to a non-public IP address as Anthropic connects: disabling is immediate, with the reason `auto-disabled: endpoint URL resolved to an invalid address`.